It is the night before a climate-tech hackathon demo, and a student team wants a single working call that turns a one-line prompt into a real slide file about renewable energy.

The PowerPoint Agent Skill does this through the Claude Messages API. It is a pre-built, Anthropic-managed Skill that creates and edits presentations. The complete request in the Python SDK, where `client` is the SDK client, reads:

```python
response = client.messages.create(
    model="claude-opus-5-6",
    max_tokens=16000,
    container={
        "skills": [{"type": "anthropic", "skill_id": "pptx", "version": "latest"}]
    },
    messages=[
        {
            "role": "user",
            "content": "Create a presentation about renewable energy with 5 slides",
        }
    ],
    tools=[{"type": "code_execution_20260521", "name": "code_execution"}],
)
```

`container.skills` makes the `pptx` Skill available in its most recently published version, and `tools` turns on code execution, which Skills require. The finished deck is saved in the code execution container. The team then takes the file ID from `response` and downloads the deck with the Files API.